**One tool signs in, another confirms**

Getting the `ant` CLI (1.43.0 or later) authenticated for Claude Models on Google Cloud (Anthropic managed) involves two different programs. Google's tool handles the sign-in, so a developer runs `gcloud auth application-default login` and skips `ant auth login`, which isn't applicable to this platform. Anthropic's tool handles the check: the active credential should read `Google Cloud` in the output of `ant auth status`.